One function builds every Claude request for a news briefing app. Now that follow-up questions travel without the earlier conversation, its author must decide which settings to drop, which to freeze and which the reader's preferences may still alter.

For message threads on the Messages API (beta header `message-threads-2026-08-12` on every request), the fields sort into three groups:

- **Create request only:** `system` and `tools`, along with any `cache_control` placed on them. Including either on a continue request is a 400.
- **Fixed for the thread:** fields such as `model`, `thinking` and `tool_choice`, which keep one value throughout. A change returns a 400 `thread_fingerprint_mismatch`.
- **Free per turn:** `max_tokens`, `stop_sequences`, `stream`, `metadata`, `service_tier` and anything else outside the first two groups. `fallbacks` is an edge case with special handling.

A reader can therefore get a longer, streamed answer on one turn and a short, unstreamed one on the next.